**Conflicting system instructions in the Claude Messages API: which one wins?**

*Top-level `system` says one thing, a later `role: "system"` message says another. I assume top-level always wins?*

It's the other way round. A mid-conversation system message, meaning a `role: "system"` entry inside `messages`, outranks the top-level `system` field for the turns that come after it. The same logic holds among system messages themselves: if two disagree, the later one has precedence over the earlier one.

Suppose your top-level prompt asks for brief code reviews, and midway through you append a system message asking for detailed ones. The detailed-review instruction governs the turns that follow. This applies on models that support the feature, such as Claude Opus 5.6.